# How to Change Tools Mid-Session in Claude Managed Agents on Amazon Bedrock

A session in the beta Claude Managed Agents API for Amazon Bedrock holds a snapshot of its agent. That snapshot, typed `BetaManagedAgentsBedrockSessionAgent`, is the resolved `agent` definition as it stood when the session was created. A mid-session update, typed `BetaManagedAgentsBedrockSessionAgentUpdate`, can alter just two parts of the configuration: `tools` and `mcp_servers`.

The update is a full replacement. Whichever array you provide becomes the new value, so entries you leave out are not preserved. To add an entry while keeping the existing ones, follow three steps.

1. **Retrieve the session.**
   ```
   GET /anthropic/v1/sessions/{session_id}
   ```
2. **Modify the array.** Take the current `tools` or `mcp_servers` array and make your change to it.
3. **Post it back.**
   ```
   POST /anthropic/v1/sessions/{session_id}
   ```

Step 1 needs the single-session endpoint, because the list of sessions does not carry the full `agent`. Each `BetaManagedAgentsBedrockSessionListItem` is a reduced object whose agent, `BetaManagedAgentsBedrockSessionListItemAgent`, has only an `id` string and an int32 `version` number. The list also omits `metadata` and `stats`, and of the session's resources it shows only memory stores, each as a type tag and two IDs. Retrieving the session by its `id` returns those other fields.

When the session is no longer needed, the same path accepts DELETE to delete it, and a POST to `/anthropic/v1/sessions/{session_id}/archive` archives it.